Accepting a directory's own trust dialog became a precondition in Claude Code 2.1.319 before that directory can supply plugin-related settings. Until the dialog is accepted, the directory's `extraKnownMarketplaces` is not contributed, and in interactive sessions its `enabledPlugins` is not contributed either. The directories subject to this rule are the ones passed to Claude Code with the `--add-dir` flag.